Requests that get larger and slower as an image-heavy chat or agentic workflow continues may have base64 images as the cause. The whole conversation history goes to the Claude API again with each request, so every embedded image is transmitted in full on every turn. Uploading the images to the Files API and referring to each by its `file_id` holds the payload down regardless of image count. That option is absent on Amazon Bedrock and Claude Models on Google Cloud (Google managed).